Sometimes one Slack channel needs Claude to reach a tool through a different account than the rest of the organization uses. In Claude Tag, an Owner or Claude Tag Admin begins on that channel's or workspace's own page and connects the service from there. Whatever credential was in effect at that spot gives way: the place's own credential gets swapped out, and one passed down from the workspace or from **Slack** is overridden there. The entry sits under **Connect new**, labeled **Connect a different** *service* **credential** beneath the service name.